A travel-booking bot built by Amara swaps its tool list depending on the page a customer is viewing, and it refreshes a "current time" line near the top of each request. Her Claude API costs show repeated cache writes where she expected reads.

With prompt caching, a breakpoint (a `cache_control` marker) declares the end of the prefix that Claude may reuse. Any byte change above that breakpoint incurs a new cache write. A timestamp counts as such a change, and so does a new set of tools.

Amara should keep the tools and system prompt above the breakpoint identical from call to call. Dynamic content, such as the time, belongs in the newest user turn. Earlier turns should be resent exactly as they were first sent, without edits or refreshed values.